`/usage` absorbed two other Claude Code slash commands, `/cost` and `/stats`, in version 2.1.118 (April 23, 2026). The merge did not remove the older names. Both remained available as typing shortcuts, and entering either one opened the relevant tab of `/usage`.

```text
/usage
/cost
/stats
```